**Q: I've read that Windows' built-in TLS breaks under srt. My understanding is that Node and Python aren't affected because they ship their own TLS. Correct?**

Yes. In the Windows (alpha) sandbox of Anthropic Sandbox Runtime (srt), clients built on Schannel, the operating system's TLS stack, cannot finish an HTTPS handshake, but clients that bring their own TLS stack keep working. That group covers Node, Python, Java, Go programs, and the OpenSSL-built `curl` from msys2 or Git for Windows.

Git for Windows itself also works, because the sandbox steers it to its OpenSSL backend by setting `http.sslBackend=openssl` in the git config that it injects. All of these clients take their trust roots from environment variables.